Cowork and Claude Code are the only products whose sessions come back from `/v1/compliance/apps/sessions/local` in some Claude Enterprise organizations, and there the captured content is kept for 30 days. Local sessions (those on users' machines) from the Google Docs, Sheets and Slides add-ins, Claude Science and every other product are left out of the Compliance API's results. This is how the endpoints behave for organizations with HIPAA readiness enabled.